An agent at Tomás's company kept following last month's release checklist, even though the engineers had corrected it in the repository. The team wrote its checklists as Claude Code skills under `.claude/skills/<skill-name>/SKILL.md`, versioned next to the code, and Tomás had uploaded a copy of each to the Skills API and pinned versions on every agent. That approach duplicates the work and drifts the moment someone edits the repo.

Repository skill discovery in Claude Managed Agents (beta `managed-agents-2026-04-01`) fits a team like this. Tomás mounts the GitHub repository as a `github_repository` resource on the session, and the skills in the root `.claude/skills/` directory are found at session start, as they exist on the checked-out branch. The session has to run on an Anthropic-hosted `anthropic_cloud` environment, because self-hosted sandboxes don't clone GitHub repositories.